**Deployment options for MCP tunnels on Claude Platform**

The Anthropic Helm chart installs an MCP tunnel stack on a Kubernetes cluster, while Docker Compose installs it on a single host such as a VM or serves for local testing. The quickstart, which uses Docker Compose with a sample Model Context Protocol (MCP) server, is the shortest path to a working tunnel. Anyone new to MCP tunnels on Claude Platform, a research preview, should get the quickstart working locally before configuring a production deployment.